An engineering manager at a retailer has been told to hand out access to an AI coding tool and let each team work out the rest. He has ten minutes with his leadership to explain why a planned rollout matters, and he needs to state what can be gained and what can go wrong.

Anthropic's guide on scaling agentic coding describes both outcomes. According to the guide, companies that successfully deploy agentic coding at scale see faster development cycles, and their engineers are freed from repetitive implementation tasks to focus on architecture and innovation. Organizations that approach the change haphazardly often meet three problems: resistance to adoption, inconsistent results, and missed opportunities to fundamentally reimagine how software gets built. The guide says "often," so the manager should present these as frequent results of a haphazard approach and avoid calling them certain.